**What "strict" mode changes in tool use**

"Strict" mode belongs to tool use, the Claude API feature in which the model can output instructions for calling tools that you describe with JSON schemas. Its effect is on the model's JSON output: in strict mode, that JSON follows the schema you supplied in the input parameters. Developers working with the Anthropic Java SDK meet it as part of the tool use feature.